Nadia is the IT administrator at a property management firm. A leasing manager has asked to build a customer portal from inside Claude, and Nadia keeps an inventory of what each add-on exposes. She needs the exact list of actions for her records.

The add-on is Jotform App Builder, a connector in the Claude marketplace for building and managing no-code apps. The actions a connector makes available in Claude are called tools, and the listing for this one shows nine:

- `send_feedback`
- `create_app`
- `edit_app`
- `search`
- `list_submissions`
- `fetch`
- `download_app_mobile_export`
- `get_teams`
- `mcp_app_request`

Nadia can copy these nine names into her inventory as written. They appear under the heading "Tools" at claude.com/marketplace/plugins/jotform-apps, on a listing that names customer portals among the connector's use cases.